**What a compromised MCP tunnel means in Claude Enterprise**

A Claude Enterprise MCP tunnel depends on a tunnel stack that an organization runs in its own cluster or host. Two items from that stack are dangerous together: the connect token and a certificate's private key. Someone who steals both can operate a proxy that Anthropic trusts and read the organization's requests. The response to a compromise therefore shuts the tunnel down and replaces it.

The full compromise response is required in five situations:

1. A connect token and a setup token could both have been exposed.
2. The private key of the certificate authority (CA) or of the server certificate could have been exposed. Exposure of the `mcp-tunnel` Secret or the `data/` directory counts too, since either can hold that key.
3. An intruder is suspected in a cluster or host that runs the stack, or in an Owner's account or session.
4. The CA fingerprint of each install has been checked, and a CA or token on the tunnel remains that nobody can account for.
5. Two attempts to revoke a leaked token have failed.

When none of the five fits, the procedure for a leaked token is the one to follow.

Scope follows the infrastructure. A suspected intruder in a cluster or host triggers the response for every tunnel with an install there. If one cluster carries installs for three tunnels, the team responds three times, once per tunnel.